**Two ways to write a cap, and what neither can reach**

Writing through the Spend Limits API, which serves Claude Enterprise organizations only, always produces a per-user override: a spend limit attached to one member. Two calls can produce it, and both need an Enterprise Admin API key with the `write:spend_limits` scope.

The direct call is `POST /v1/organizations/spend_limits`. In the Python SDK's beta namespace it takes a `scope` naming the user, a `period`, and an `amount` expressed as a decimal string in minor units such as cents. The object it returns includes `id` and `amount`.

```python
import anthropic

client = anthropic.Anthropic()

spend_limit = client.beta.organization.spend_limits.set(
    scope={"type": "user", "user_id": "user_01AbCdEfGh"},
    amount="500000",
    period="monthly",
)
```

The second call starts from an increase request, which is a member's ask for a higher limit. Approving it through `POST /v1/organizations/spend_limit_increase_requests/{id}/approve` writes the override and resolves the request in a single step:

```python
increase_request = client.beta.organization.spend_limits.increase_requests.approve(
    "slir_01AbCdEfGhIjKlMnOpQrSt", amount="75000", suppress_notification=True
)
```

The difference shows up in the review queue. Suppose a member has a request waiting and an administrator uses `set` to give them more room. The cap changes, but the request remains pending exactly as before, and a job that lists pending requests will still return it. When the goal is to answer the request, `approve` is the call to make.

Neither call can change a default. A manager who wants a new limit for a whole group, a seat tier or the organization sets it in claude.ai Organization settings, because this API has no write path for those levels.